"Tunnel edge" names the Cloudflare edge servers that cloudflared, the connector in your network, dials out to for an MCP tunnel on Claude Platform (research preview). Their IP ranges are `198.41.192.0/19` and `2606:4700:a0::/44`, reached on port 7844 over TCP and UDP. Responsibility is split: Cloudflare operates the underlying network, while Anthropic provisions and controls the tunnel that runs over those servers.